# How to drive the agentic loop for client tools on the Claude API

Client-executed tools are the ones that your application runs. The group includes user-defined tools and Anthropic-schema tools such as `bash` and `text_editor`. Claude can't run your code, so each call is a round trip: the model asks, you execute, you report back, and the model continues. Repeating that cycle is the agentic loop, and your application drives it.

Build it as a `while` loop keyed on the response's `stop_reason`.

1. **Send the first request.** Include your `tools` array and the user message.
2. **Check the stop reason.** A value of `"tool_use"` means that the response holds one or more `tool_use` blocks. Each block carries a tool name and a JSON object of arguments.
3. **Run every requested tool.** Extract the arguments, perform the operation, and format each output as a `tool_result` block.
4. **Send a follow-up request.** It contains the original messages, the assistant's response, and a user message with the `tool_result` blocks.
5. **Return to step 2** for as long as `stop_reason` is `"tool_use"`.

## Handle the exit

Any other stop reason ends the loop. Examples are `"end_turn"`, `"max_tokens"`, `"stop_sequence"` and `"refusal"`. Leaving the loop doesn't guarantee a finished answer: Claude has either produced its final answer or stopped for a different reason, and your application should handle that second case.

## If a tool is slow

Async tools are an optional approach for a slow user-defined tool. You answer the call with a `tool_result` block before the tool finishes, then send the tool's output later. The five steps above describe the standard loop, and they have to be changed if you adopt async tools.